**Q: What should I look at when auditing label skew in a classification eval for a Claude API app?**

Begin with the label distribution: count how many cases carry each label. Then compute the majority-class baseline, the score earned by always predicting the most common label, and report it beside the model scores. If 90 of 100 reviews are labeled positive, that baseline is 90% accuracy, which puts a model's 91% in perspective. When the set has both positive and negative cases, prefer three metrics to accuracy alone. Precision is the share of predicted positives that are correct, recall is the share of real positives found, and specificity is the share of real negatives correctly rejected.